Marta is writing a bot for her sales team's Zoom calls. It needs to ask the server for notifications, recognize them when they arrive, and announce that it can start taking audio.

Three message types in Zoom RTMS cover this, according to the RTMS_MESSAGE_TYPE table (the numbered list of message kinds) in the partner-built Zoom plugin for Claude:

- 5 EVENT_SUBSCRIPTION travels from client to server and subscribes to or unsubscribes from events.
- 6 EVENT_UPDATE travels from server to client and carries an event notification.
- 7 CLIENT_READY_ACK travels from client to server and says that the client is ready to receive media.

Her bot therefore sends types 5 and 7 and listens for type 6. When she later wants to stop some notifications, she uses type 5 again, since the same message type handles both subscribing and unsubscribing.